A developer of an expense-report agent has a deployment script that treats any successful reply as finished. One day the stored record shows an empty permission field, although the script meant to limit the agent to reading.

The script creates a `wag` credential, the vault entry used by workload authorization grants (beta) in self-hosted Claude Managed Agents to have the server obtain an OAuth token for an agent. Creating it has a follow-up step: read the response. If the scope or tenant that was sent is missing or `null` there, delete the credential and add it again.

The check matters because without a scope, the authorization server's rules set the access. When re-adding with the `ant` CLI, `auth` goes in the `--auth` flag, since some releases drop `scope` from standard input with no error.